Hana has written and unit-tested a function that converts currencies inside her Model Context Protocol (MCP) server. She assumes that having the code in place is enough for AI applications to invoke it, and a reviewer asks whether the server actually announces the feature anywhere.

The reviewer has a point. In MCP version `2026-07-28`, a capability is a declared feature, and each capability unlocks specific protocol features on a per-request basis. Server features that are implemented must be advertised in the server's capabilities. Tool invocation in particular requires the server to declare tool capabilities. Hana therefore needs her server to declare tool support among the capabilities it returns in response to `server/discover`. The same rule applies to any other server feature she implements later, such as prompt templates.